A smartwatch companion app has a toggle for short replies. When the wearer flips it during a long chat with Claude Haiku 5.5, the developer wants answers to shrink without losing the cached conversation.

The Claude API request for this has two parts. Top-level `system` stays byte-identical and keeps its `cache_control` marker, the prompt caching breakpoint. The new instruction travels as a mid-conversation system message, a `role: "system"` entry placed after the history and the latest user turn.

```json
"system": [{"type": "text", "text": "<stable core>", "cache_control": {"type": "ephemeral"}}],
"messages": [
  ...history,
  {"role": "user", "content": "..."},
  {"role": "system", "content": "Terse mode enabled - keep responses under 40 words."}
]
```

Here `...history` stands for the earlier turns. Nothing ahead of them changes, so the cached prefix still matches. Claude Haiku 5.5 accepts this shape without a beta header on platforms that support the feature. Claude Sonnet 5 does not offer it.